A bootcamp student has just finished a login form and wants feedback before showing it to her mentor. She has an AI review plugin set up in Claude Code but is unsure what to type to start it.

The CodeRabbit plugin gives her two ways. The first is a command that reviews her code changes:

```
/coderabbit:review
```

The second is an ordinary request in natural language. The plugin's marketplace listing gives three examples: "Review my code", "Check for security issues" and "What's wrong with my changes?" Because plain requests work, she does not have to remember the command. For a login form, "Check for security issues" matches what she cares about. Either way, the CodeRabbit CLI must be installed and authenticated before she uses the plugin.